**`multiagent` set to null in Python, TypeScript, Ruby and C#**

`"multiagent": null` in an update request clears an agent's entire `multiagent` block in Claude Managed Agents (beta). That block is the configuration that lets the agent hand work to other agents as subagents or in dynamic workflows. Four SDK languages write it as follows:

| Language | Form |
| --- | --- |
| Python | `multiagent=None` |
| TypeScript | `multiagent: null` |
| Ruby | `multiagent: nil` |
| C# | `Multiagent = null` |

A `null` placed on one setting inside the block has a narrower effect and only resets that setting to its default.